# Decision guide: is Claude for PowerPoint right for this task, and what should I ask?

Claude for PowerPoint is a PowerPoint add-in for Pro, Max, Team, and Enterprise plans.

**First, can it run where you work?** It cannot if you use PowerPoint on iPad or on Android, PowerPoint 2016 or 2019 with a perpetual or volume license, or a Microsoft 365 PowerPoint build older than the SharedRuntime threshold. PowerPoint on the web is one supported alternative.

**Next, match the need to a kind of prompt.**

*You need new consulting content.* Claude produces sections and summaries. Ask "Create a competitive landscape slide comparing 4 players," "Summarize these survey results," or "Build a market sizing section with TAM, SAM, SOM slides." A person must still review anything that becomes a final client deliverable.

*The deck exists but is dense or repetitive.* Refine it iteratively with "Combine slides 5 and 6 into a single summary," "Make the recommendations section more visual," or "Simplify the text on slide 3, it's too dense."

*You have raw numbers or lists and want visuals.* Claude turns them into diagrams and native charts, meaning PowerPoint charts you can edit directly. Use "Add a pie chart showing market share breakdown," "Create a bar chart from this data table," or "Convert these bullet points into a process flow."

*The content is right but the order is wrong.* Re-sequence with "Reorder slides to lead with recommendations first." Navigation slides come from "Create an agenda slide that reflects the current structure" and "Add transition slides between each major section."